**Tracing what Claude Tag did from a channel**

Someone reviewing work that a Claude Tag channel session performed will see Claude's own accounts. A connected tool other than Slack or GitHub records the action in its audit log under an admin-provisioned service account. A commit or pull request carries the Claude GitHub App, and a pull request includes a link to the originating Slack thread. Messages in Slack are posted as the Claude app. Together these accounts make up Claude Tag's service-account identity.